Only one string is accepted for choosing fallback models in the Claude API's server-side fallback beta, which retries refused requests elsewhere:

```json
{ "fallbacks": "default" }
```

Anything else has to be a list of entries, so a bare model name as a string is rejected. The string `"default"` works with `server-side-fallback-2026-07-01` but fails with `server-side-fallback-2026-06-01`, where a list is the alternative to changing betas. Either mistake returns the 400 error `fallbacks: Input should be a valid array`.